On the go-live checklist for a wedding-venue booking platform, the contract-summary feature has one ticked box: requests to Claude through the Claude API already run in parallel. Two more deployment considerations belong on the list.

**Liability.** Errors in a legal summary could lead to legal liability for the organization or its clients. The team needs to understand those implications and provide disclaimers or legal notices stating that the summaries are generated by AI and should be reviewed by legal professionals.

**Input formats.** The prototype only extracts text from PDFs, but real documents might come as PDFs, Word documents, text files or other formats. Venues that send Word contracts would be left out. The data extraction pipeline has to convert every file format that the platform expects to receive, so the developer lists those formats and covers each one before release.